Managing the IP allowlist with the Claude Admin API (beta) lets the systems that run an organization's networks maintain the list themselves. It suits three kinds of work. The first is adding an address, such as the new IP address of an office that moved, which an enabled allowlist blocks until it is added. The second is removing ranges that the organization no longer uses. The third is reading the list for an audit.